A data analyst is building a weekly report and wants a list of the evaluations in Zoom that were produced automatically. The Zoom Quality Management API has an operation for this, recorded in the `quality-management.md` reference of the Zoom plugin in Anthropic's knowledge-work-plugins repository. `GET /qm/automated_evaluations` lists automated evaluations, and its operation ID, the name that identifies the operation, is `ListAutomatedEvaluations`. Added to the base URL that the reference gives, the request is:

```
GET https://api.zoom.us/v2/qm/automated_evaluations
```

This is a different path from `GET /qm/evaluation`, which lists evaluations and sits under the same Evaluations tag. The analyst should copy the automated path exactly, with its underscore and plural ending. The reference also advises checking the Zoom API Hub operation page for the exact scopes before implementation.